**Once the sandbox for a Claude agent lives on our hardware, does Anthropic drop out of the security picture entirely?**

No. Security for self-hosted sandbox environments in Claude Managed Agents (a beta feature) follows a shared responsibility model, so neither party carries all of it. The architecture is split as well. Tool execution, files, and network egress stay in infrastructure that you control, where your worker process runs each tool call. Anthropic keeps running the agent, receives tool inputs and outputs so the model can decide what to do next, and stores skills and memory stores, of which your sandbox holds a copy for the session. One concrete task on your side: on Claude Models on Google Cloud (Anthropic managed), keep the worker's credentials out of reach of tool calls.